**Q: Extended thinking works on any Claude model and with whatever budget I feel like, right?**

A: Neither assumption is safe. On Claude Platform, extended thinking is governed by budget rules, so the budget you choose has to fit those rules. Support for extended thinking is also specified per model, which means that one Claude model supporting it tells you nothing certain about another. Do two checks before writing the request. First confirm that the model you intend to call supports extended thinking, and then read the budget rules and pick your budget within them. Anthropic's extended thinking reference holds both the budget rules and the model support details, and it is a separate page from the thinking configuration reference.